Wei tests software for a freight broker and needs a realistic fake reply so that his test suite can run without contacting AWS. His first hand-written stub had only an ID and a state, and the parser under test expects much more.

He can model the stub on the sample 200 response of Get Session (Amazon Bedrock), the beta Claude API endpoint that retrieves a Managed Agents session through `GET /anthropic/v1/sessions/{session_id}`. Its top-level fields are `id`, `agent`, `archived_at`, `budget`, `created_at`, `created_by`, `environment_id`, `metadata`, `outcome_evaluations`, `resource_arn`, `resources`, `stats`, `status`, `title`, `type`, `updated_at`, `usage`, `working_directory` and `execution_identity`.

The sample supplies usable values too: `id` is `sesn_011CZkZAtmR3yMPDzynEDxu7`, `status` is `idle`, and `working_directory` is `/mnt/workspace`. Because `archived_at`, `budget` and `resource_arn` are `null` there, Wei also checks that his parser accepts nulls in those fields.